The founder of a small bakery chain, Yusuf, asks for an on-brand Instagram caption on his first day using Claude Cowork. He has never set up any brand rules there, so nothing exists in the conversation or in his folder.

Tribe AI's Brand Voice plugin covers this case in its `/brand-voice:enforce-voice` command. The command looks for guidelines in the session first and then in `.claude/brand-voice-guidelines.md` inside the working folder. If neither turns anything up, it has Claude ask the user to do one of three things:

- run `/brand-voice:discover-brand`
- run `/brand-voice:generate-guidelines`
- paste the guidelines directly

Yusuf happens to have a one-page style note from his designer, so pasting it is an option open to him. The command's content steps begin once guidelines are loaded.